**Giving a deploy pipeline `workspace:developer` tokens in one workspace**

Suppose a deploy pipeline presents a JWT from a federation issuer and should receive Claude API tokens with the `workspace:developer` scope, acting as one service account in one workspace. The JSON below expresses that: it points to the issuer, lists four claims to match, names the rule `prod-deploy-pipeline`, and identifies the service account and workspace.

```json
{"issuer_id": "fdis_01SDCCSbTxrXDpWc1phhtcfK",
 "match": {"claims": {"event_name": "push", "ref": "refs/heads/main", "repository_id": "123456789", "repository_owner_id": "987654321"}},
 "name": "prod-deploy-pipeline",
 "oauth_scope": "workspace:developer",
 "target": {"service_account_id": "svac_01SDCCSbTxrXDpWc1phhtcfK", "type": "service_account"},
 "workspace_id": "wrkspc_01AbCdEfGhJkLmNpQrStUvWx"}
```

Posted to `/v1/organizations/federation_rules` with an `org:admin` OAuth access token, this is a request body for Create Federation Rule.